**We maintain code paths for both adaptive thinking and the older extended thinking. Is there a `tool_choice` setting they can share?**

Two values work on both paths in the Claude API: `auto` and `none`. Either one is accepted with adaptive thinking and with extended thinking, which is deprecated.

The paths diverge on `any` and `tool`, the values that force a tool call. Paired with extended thinking, both return a 400 error, so keep them out of that branch. Adaptive thinking accepts `any` and `tool`, except on models that don't support forced tool use, and its forced response opens with the call and contains no thinking block. For one configuration that lets Claude call tools under both thinking types, choose `auto`.